The "New survey" button, in the upper right corner of Analytics > Surveys, starts the creation of a Claude survey, a short set of in-product questions for users. After clicking it, the admin names the survey, sets a start and end date, chooses the audience, and picks where the survey appears (Cowork, Chat, or both). The admin then reviews the questions and checks the preview. The last step is to schedule the survey or save it as a draft. Surveys are in beta for Enterprise plans and unavailable to organizations using customer-managed encryption keys (CMEK) during the beta.